`organization_role: admin` is off limits to federated tokens in Claude Platform's Workload Identity Federation (WIF). A federated token, which acts as a service account, cannot set that value on a new service account or on an existing one, and the restriction holds even when the account is already `admin`. Setting the role requires an interactive token from a user's own login, or the Claude Console. Federated tokens are likewise unable to invite, change or remove the organization's admins.